**Writing your own summarization prompt for a Claude conversation**

Suppose a coding agent on Claude Opus 5.5 needs its summaries to list the files it changed. Opus 5.5 has preserved thinking, meaning its thinking blocks are checked against the conversation that produced them. If the summary should draw on the earlier reasoning, the compaction type matters: on-demand compaction (beta `compact-2026-09-04`) always gives its summarizer that thinking, but threshold compaction leaves it out once a custom prompt is supplied. The custom prompt itself goes in the `instructions` parameter of the Claude API's server-side compaction.